**Briefing: Lyft's Claude-powered customer support assistant**

**The company.** Lyft is a large transportation company based in North America. It is a global mobility platform operating across six continents and thousands of cities, and its support contacts range from simple fare questions to complex issues.

**The deployment.** Lyft uses the Claude Platform, Anthropic's product for building with Claude models, to power an AI assistant that handles customer support for both riders and drivers. Anthropic's case study of Lyft does not name a specific Claude model version.

**How the assistant works.** It greets the customer by name and investigates that customer's specific situation. Anthropic's case study says issues that once meant a 5-to-10-minute wait followed by extended back-and-forth are now resolved in seconds.

**Where people come in.** Some cases need human judgment: safety concerns, complex disputes, and situations that call for empathy. The system routes these to human agents and gives them an AI-generated summary of the conversation, which lets them understand the issue faster.

**Reported results.** Anthropic's case study gives two headline figures for Lyft's use of Claude:

- Customer support resolution time fell by over 87%.
- Decision-making accuracy improved by over 30%.

Both numbers are stated as lower bounds ("over"), and both describe Lyft's own support operation.